**Q: Can't find `EnvironmentWorker` in the Ruby SDK. Wrong version?**

Ruby isn't among the languages that have it. `EnvironmentWorker`, the class that registers custom tool implementations in a Claude Managed Agents self-hosted sandbox (beta), ships in three SDKs only: Python, TypeScript and Go. To serve a custom tool from a prebuilt worker, write the worker in one of those. Switching to the `ant` CLI worker won't help, since it cannot register custom tool implementations.

Once you choose a language, note the name of the tool factory, which is how you give the worker both the built-in toolset and your own tools. Python and TypeScript call it `tools`, while Go calls it `ToolsFunc`.